**Q: Isn't the brand guidelines example in the Claude Cookbook only a PowerPoint color theme?**

No, it covers more than colors and more than slides. Brand Guidelines is an example custom skill, meaning a package of organizational knowledge that you upload for Claude, in the Claude Cookbook tutorial of October 15, 2025. Its job is to make documents follow corporate brand standards. The skill applies consistent colors, fonts and layouts, ensures logo placement and usage, and maintains professional tone and messaging. It works across Excel, PowerPoint and PDF documents.

The tutorial uploads it from `custom_skills/applying-brand-guidelines` with the display name "Corporate Brand Guidelines". The underlying Python SDK call looks like this, with `files_from_dir` imported from `anthropic.lib`:

```python
skill = client.skills.create(
    display_name="Corporate Brand Guidelines",
    files=files_from_dir("../custom_skills/applying-brand-guidelines"),
)
```